The design-space-explore skill in Anthropic's Claude for Manufacturing plugin expects some CAD variants to fail. When geometry does not regenerate at the extreme of a parameter range, Claude reports the failure for that variant and does not abort the batch. The skill also notes that CAD operations are slow, so it handles generation as a long-running batch rather than a single blocking call, and it calls for progress reporting instead of silence until the end.